A logistics company builds its AWS resources with an in-house script, whose default bucket has Object Lock on and versioning off. The developer of its shipment-tracking assistant wants to use that script for the bucket that will hold Claude safety data.

Customer-owned storage in Enterprise Frontier Safeguards (EFS), a Claude Platform beta, lets you create the resources your own way as long as they match the setup file from the Claude Console. That file gives the Amazon S3 bucket these core settings:

- Versioning is on.
- Default encryption uses the bucket's KMS key, named by its key ARN, with S3 Bucket Key on.
- Public access is blocked.
- ACLs are off (`BucketOwnerEnforced`).
- S3 Object Lock is off.

The script's two defaults both need reversing. The file also sets lifecycle rules, inventory reports and a bucket policy.